The agent-development skill in the plugin-dev toolkit describes two methods for creating an agent for a Claude Code plugin. Method 1 is AI-assisted generation, which relies on a prompt pattern extracted from Claude Code; the result is then converted into an agent file with frontmatter. Method 2 is manual creation, in which the author picks the frontmatter values, writes the system prompt and saves the file. An agent here means an autonomous subprocess defined in a Markdown file with YAML frontmatter.